Zero data retention (ZDR) does not extend to Claude Managed Agents (beta), with one exception: self-hosted Managed Agents under Legacy ZDR. Outside that case the product is not eligible. Managed Agents sessions are stateful resources, and a session's transcript persists until you delete it.